Two labmates in a neuroscience group both have single-cell RNA sequencing (scRNA-seq) data to combine across experiments. One has already annotated her cells by type; the other has no annotations at all. They ask whether the same model suits both. The model selection guide in the scvi-tools skill of Anthropic's Bio-Research plugin gives them different answers, and the deciding factor is labels.

For plain scRNA-seq data the guide names scVI, whose primary uses are unsupervised integration, differential expression and imputation. For scRNA-seq data with labels it names scANVI, whose primary uses are label transfer and semi-supervised integration. The unannotated dataset therefore goes to scVI, and the annotated one goes to scANVI. The skill's decision tree sends the case without labels to `references/scrna_integration.md` and the case with cell type labels to `references/label_transfer.md`.